The Claude Security plugin for Claude Code doesn't replace your existing source-code security tools. Run it alongside static analysis, dependency scanning, and code review. Its multi-agent scan reasons about your code the way a human security researcher would, and that kind of reasoning complements the deterministic checks that those other tools provide. The plugin serves as one layer, the deep scan, in a defense-in-depth stack.